A 401 or a credential error from a Claude API SDK after `ant auth login` can mean that the SDK and the `ant` CLI are using different config folders, leaving the login unseen by the SDK. The folder that `ant` uses appears as `Config dir` in the output of `ant auth status`. Directing the SDK to that same path resolves the mismatch, and the variable that does it is `ANTHROPIC_CONFIG_DIR`.